Whatever memory limit your server has today, `6Gi` if you never changed it, must carry over when you redeploy an old self-hosted Claude Managed Agents release on Kubernetes. Skipping this leaves the old chart's 4 GiB limit in force, and any session with a thread above 512 MiB then ends for good. Make the edit before the redeploy begins, in the old server values file, under `server.resources.limits.memory`.